**Finding known contradictions and lag risks for Zoom on Unreal**

Known contradictions and lag risks around the Zoom Meeting SDK's Unreal wrapper are not spelled out in the short Unreal pointer file of the Zoom plugin for Claude, a plugin for planning, building and debugging Zoom integrations. That pointer, `references/unreal.md` in the Meeting SDK skill within `anthropics/knowledge-work-plugins` on GitHub, sends readers elsewhere for them. The destination it gives is `../unreal/references/versioning-and-compatibility.md`.